**Questions and answers: one subscription for Claude and Claude Code**

*Do I need a second subscription to use Claude Code?*
No. An individual Pro, Max, or Ultra plan includes Claude on the web, desktop, and mobile apps as well as Claude Code.

*Which of the two should I use for what?*
Claude suits writing, research, and analysis. Claude Code is built for terminal-based coding workflows: it gives you Claude models directly in the terminal or a supported IDE, so you can delegate complex coding tasks while keeping transparency and control.

*Does chatting in the Claude apps reduce what I have left for Claude Code?*
Yes. On Pro, Max, and Ultra, both tools count against the same usage limits, so a long research session in the desktop app leaves less room for coding, and the reverse is also true.

*How do I see where I stand?*
Run `/status` in Claude Code to view your remaining allocation. Warning messages also appear as you approach any limit.

*My Max or Ultra plan includes monthly API credits. Can Claude Code spend them?*
It can't. Those credits don't work in Claude Code or the Claude apps, and they can't be used for usage credits, the feature that lets you continue past plan limits.

*Is there a case where Claude Code ignores my subscription?*
Yes. An `ANTHROPIC_API_KEY` environment variable on your system takes the place of your subscription for authentication, whether the plan is Pro, Max, Ultra, Team, or Enterprise, and you then pay API usage charges instead of using the included usage.